`is_error` and `status` exclude each other on a `tool_result` block in the Claude Messages API. The `status` field belongs to async tools, and a block that has both fields draws the 400 error `` `status` and `is_error` cannot be sent together ``. Setting `is_error: false` doesn't avoid it, because the field counts whatever its value. Remove `is_error` and let `status` carry the outcome. A result that failed looks like this:

```json
{
  "type": "tool_result",
  "tool_use_id": "<id of the tool_use block>",
  "status": "failed",
  "content": "The export stopped because the disk was full."
}
```